# Troubleshooting: a parser finds empty values in the Bedrock Archive Agent response

This entry applies to code that reads the agent object returned by the beta Archive Agent endpoint of Claude Managed Agents on Amazon Bedrock, `POST /anthropic/v1/agents/{agent_id}/archive`. Each fix compares the parser with the field names in Anthropic's example response.

**The execution role is blank.** The parser may be looking for a key named `arn`. Inside `execution_identity`, the Amazon Resource Name (ARN) is stored under `role_arn`, next to a type of `aws_role`:

```json
"execution_identity": {
  "role_arn": "arn:aws:iam::111122223333:role/ExampleAgentRole",
  "type": "aws_role"
}
```

**An MCP server seems to have no address.** MCP stands for Model Context Protocol. The example entry in `mcp_servers` has only three keys: `"type": "aws_agentcore_gateway"`, a `name` (`example-mcp`), and a `gateway_arn`. Read the last one, whose example value is `arn:aws:bedrock-agentcore:us-east-1:111122223333:gateway/example-gateway-a1b2c3d4e5`.

**A toolset has no server name.** Check the entry's `type` first. Of the two example entries in `tools`, the `mcp_toolset` entry names its server in `mcp_server_name`, while the `agent_toolset_20260401` entry has no such key.

**The permission policy cannot be found.** It sits one level down, in `default_config`, beside `enabled`. It is also an object and not a bare string. The `configs` list is empty for both example toolsets, so a parser that searches only there finds nothing:

```json
{
  "configs": [],
  "default_config": {
    "enabled": true,
    "permission_policy": {
      "type": "always_ask"
    }
  },
  "type": "agent_toolset_20260401"
}
```